**The Claude Cookbook notebook on dynamic workflows**

"Orchestrate subagents at scale with dynamic workflows" is a Claude Cookbook notebook published on July 22, 2026. It uses the Python Claude Agent SDK to launch a Claude Code dynamic workflow (a script-coordinated run of many subagents) that fact-checks a draft investor update against source documents. Running it end to end costs roughly $2 to $4 in API usage, and more if a stage fails and the run retries. The model is set as follows:

```python
MODEL = "claude-sonnet-5-5"
```